A developer at a small publisher wanted to try automated ad review, but her company had no written ad policy she could test with. She needed realistic input to learn from.

Anthropic's claude-cookbooks GitHub repository includes one. The file `capabilities/content_moderation/data/ad_creatives/policies.md` is a sample "Ad Creative Acceptance Policy" for Northwind Media Network, a made-up company. It serves as example data for the cookbook "Content policy enforcement with Claude", which turns a written content policy into rules a program can enforce.

The cookbook describes content moderation as checking content against a written policy before it goes out, then deciding whether to publish it, reject it, or send it to a human reviewer. The Northwind file supplies the written policy for ad creatives, the ads that advertisers submit. She can open it and read clauses such as 3.2: "Every creative must clearly identify the advertiser — a brand name or logo must be visible."